By default, every run of the MCP tunnels command `setup renew-cert` (Claude Platform, research preview) issues a fresh server certificate, because its skip threshold defaults to `0`, meaning always renew. To leave a certificate in place while it still has plenty of life, give the command a duration: when the remaining validity exceeds it, nothing is renewed. That threshold is set with `--renew-before`.